**Got a `403` with `ip_not_in_allowed_range` while tagging projects from my laptop at home. Should I create an Admin API key with more scopes?**

More scopes aren't the fix, because this error concerns where the request came from. In the Claude Admin API for project tags (beta, header `ce-project-tags-2026-10-09`), the error code `ip_not_in_allowed_range` with status `403` means that the request originated outside your organization's IP allowlist, the set of addresses permitted to send requests. Send the request from an allowed address.

A scope problem looks different: it's a `403` error with no error code, which means that the Admin API key lacks the scope that the request needs. Checking for `error.details.error_code` tells the two cases apart.